One call in a language-tutoring app, the essay review, feels slow. The developer wants extra diagnostics on that call alone and wonders whether they will run inside or outside the logging that the shared client already applies.

Anthropic SDK middleware, code that runs around each HTTP request and response, can be added for a single request. Every Anthropic SDK other than C# places the added middleware after the client's own, so the client's middleware wraps it. In Python, `with_middleware()` returns a copy of the client; the copy shares the HTTP client and shouldn't be closed.

```python
from anthropic import Anthropic

def log(request, call_next):
    print("log before")
    return call_next(request)

def diagnose(request, call_next):
    print("diagnose before")
    return call_next(request)

client = Anthropic(middleware=[log])
message = client.with_middleware(diagnose).messages.create(
    model="claude-opus-5-6",
    max_tokens=1024,
    messages=[{"role": "user", "content": "Review this essay: ..."}],
)
```

Here "log before" prints ahead of "diagnose before".